**"Claude for Intune (Public)" in the Microsoft Entra admin center**

"Claude for Intune (Public)" is the entry under Enterprise applications in the Microsoft Entra admin center where an admin confirms admin consent for Claude for Intune, the managed Claude iOS app. The admin opens it, selects Permissions, and looks at the "Admin consent" tab. "Microsoft Mobile Application Management" should be listed there. If it is missing, the admin selects "Grant admin consent" on the same page.